Lena, a freelancer, is writing a tool for a podcast producer that books interview calls and later fetches what was recorded. She needs to know which permissions to ask Zoom for. These permissions are called scopes, and the authentication guide in the Zoom plugin (Anthropic's knowledge-work-plugins repository) lists eight common ones in read/write pairs:

| Scope | Description |
|---|---|
| `user:read` | Read user profile |
| `user:write` | Update user profile |
| `meeting:read` | Read meeting data |
| `meeting:write` | Create/update meetings |
| `recording:read` | Access recordings |
| `recording:write` | Manage recordings |
| `phone:read` | Read Zoom Phone data |
| `phone:write` | Manage Zoom Phone |

Going by these descriptions, creating the interview meetings corresponds to `meeting:write` and fetching the recordings to `recording:read`. The two `phone` scopes concern Zoom Phone, which Lena's tool does not touch.